**Q: Two Zoom API errors: meeting creation stops working at 100 a day, and parallel DELETE calls fail. Fixes?**

The rate-limits reference in the Zoom plugin (Anthropic's knowledge-work-plugins repository) covers both.

When meeting creation fails at 100/day, the cause is a per-user limit, and the fix is to use a different host. That limit covers meeting and webinar create/update operations, applies to all Meeting/Webinar IDs hosted by a specific user, and resets at 00:00 UTC.

For concurrent DELETE errors, serialize the DELETE operations on the same user, sending each one after the previous call has finished. Zoom allows only 1 concurrent DELETE on the same userId.